`TracerProvider()` is the first of four steps for tracing Anthropic Python SDK calls with OpenTelemetry. After building it, attach a span processor with `provider.add_span_processor(...)`, register it with `trace.set_tracer_provider(provider)`, and call the Claude API through a plain `Anthropic()` client. Registration must come before the first call that should be traced.

```python
from anthropic import Anthropic
from opentelemetry import trace
from opentelemetry.sdk.trace import TracerProvider
from opentelemetry.sdk.trace.export import ConsoleSpanExporter, SimpleSpanProcessor

provider = TracerProvider()
provider.add_span_processor(SimpleSpanProcessor(ConsoleSpanExporter()))
trace.set_tracer_provider(provider)

client = Anthropic()
message = client.messages.create(
    model="claude-opus-5-6",
    max_tokens=1024,
    messages=[{"role": "user", "content": "Hello, Claude"}],
)
```